**`serverCommand` entries in Claude Code MCP lists**

`serverCommand` is an entry key in Claude Code's `allowedMcpServers` and `deniedMcpServers` settings, the lists that filter which MCP (Model Context Protocol) servers can load. It identifies a stdio server by what launches it. The value is a single array containing the command followed by its arguments:

```json
{ "serverCommand": ["npx", "-y", "@modelcontextprotocol/server-filesystem", "."] }
```

When deciding whether the entry applies, Claude Code compares this array with the command and arguments set in the server's configuration.